**Are post-backup records gone for good?**

*A user of our self-hosted Claude Managed Agents deployment needs something written two hours after the backup that we restored. I assumed it was wiped. True?*

The live deployment no longer has it, since a restore discards everything that clients wrote after the backup started. The records themselves remain in the database whose name ends in `_upgraded` (`<database>_upgraded`), which holds what clients wrote between the backup and the restore. It stays until you delete it, and deleting it is permanent. Given this request, leave it in place until you're sure that nobody needs those records. The `/workspace` files of sessions created since the backup are a different matter: starting the sandboxes deleted them unless you copied them out.